Readings arrive steadily from sensors in a commercial greenhouse, and a data engineer has to process them as a stream in MongoDB Atlas. Her tasks include setting up a place for the work to run, wiring in where data comes from and where it goes, and finding the cause when a processor misbehaves.

The `mongodb-atlas-stream-processing` skill, one of eight in the MongoDB Atlas (Managed MCP) plugin in the Claude marketplace, is meant for this. It manages MongoDB Atlas Stream Processing (ASP) workflows. According to its description, it handles five areas: workspace provisioning, data source/sink connections, processor lifecycle operations, debugging diagnostics, and tier sizing. Her setup step falls under workspace provisioning, her wiring under source and sink connections, and her troubleshooting under debugging diagnostics. A question about which tier suits the workload falls under tier sizing.